After deciding whom to reach, a Claude user has several ways to move contacts onward: enrollment in a sequence or campaign, addition to a call list, or export to the user's own customer relationship management (CRM) system. The outcome can then be checked contact by contact, for every one of them. These actions and the follow-up check are listed in the Claude marketplace as capabilities of the Common Room connector.